Every new feature Lucía ships for her gym-booking product seems to break something old, and she wonders whether the quick fixes she made to get a first version out were a mistake. Anthropic's Founder's Playbook, a guide for AI-native startups, says that accumulating some technical debt, the shortcuts in code built for speed and validation, was a reasonable tradeoff for velocity at the MVP (minimum viable product) stage. In the Launch phase that debt "starts accruing interest," and the longer it goes unaddressed, the more expensive it is to fix.

The guide's remedy has three parts. Lucía runs a systematic architectural audit to identify structural weaknesses. She then does targeted refactoring aimed at the worst of them. Finally, she meaningfully expands test coverage, so that the next round of feature work doesn't reintroduce the same problems she has just repaired.